**When a question about an account comes up**

Recent activity, open items, where a deal stands: whichever of these a salesperson needs, the request should say so by name. The place to send it is the channel for that account, and the time is whenever a new question about the account or any of its deals arises. With the CRM connected to that channel, Claude Tag (Claude added to the channel as @Claude) takes the request and pulls the state that was asked for.